**Q: Exact header value for turning on the advisor in the Messages API?**

Send the beta header `advisor-tool-2026-03-01`. It is required because the advisor tool is in beta on the Messages API. The tool lets a faster, lower-cost executor model get strategic guidance from a higher-intelligence advisor model in the middle of a response.

The header is one of two pieces. The other is the tool definition: add a tool of type `advisor_20260301`, with the advisor model, to the request's `tools`. Copy both strings carefully, since they are formatted differently. The header uses hyphens and includes the word `tool`, and the tool type uses an underscore followed by the digits with no separators.